**Anthropic Java SDK 2.40.0**

Version 2.40.0 of the Anthropic Java SDK extended its coverage of Claude Managed Agents on 2026-06-09. It added support for Managed Agents deployments and for environment variable credentials. Version 2.39.0 carries the same date, but it dealt with new models and fallbacks on refusal.